**Scorecards and analysis for a single conversation in Zoom Revenue Accelerator: which endpoints?**

The Zoom Revenue Accelerator API exposes three GET endpoints under `/zra/conversations/{conversationId}/` for this kind of data:

```
GET /zra/conversations/{conversationId}/content_analysis
GET /zra/conversations/{conversationId}/interactions
GET /zra/conversations/{conversationId}/scorecards
```

The `content_analysis` path gets the conversation's content analysis under the operation ID `getConversationContentAnalysisById`. The `interactions` path gets its interactions, and the operation ID is the singular `getConversationInteraction`. The `scorecards` path gets its scorecards through `getConversationScorecardsById`. Each is a separate operation in the Conversations tag, so fetching all three takes three requests. The Zoom plugin's reference lists the same three paths under `/iq/` as deprecated, and it advises checking each operation's exact scopes on the Zoom API Hub.